**Reading the log of the Claude Cookbook RAG evaluation: questions 31 to 40**

The end-to-end evaluation in the Claude Cookbook's Retrieval Augmented Generation (RAG) guide, published July 2, 2024, works through 100 questions and prints its running accuracy. In one recorded pass, with Claude 3 Haiku generating and Claude 3.5 Sonnet judging, two checkpoints read:

```
Processed 30/100 questions. Current Accuracy: 0.6000
Processed 40/100 questions. Current Accuracy: 0.6750
```

An accuracy of 0.6000 after 30 questions is 18 correct, and 0.6750 after 40 is 27 correct, so nine of the ten answers in between passed. Three of them show the range of topics tested.

- **Regional launches (35).** Claude.ai and the Claude iOS app came to Europe in May 2024 and to Canada afterward, in June 2024.
- **Prompt leaks (39).** Deciding whether to guard against leaks means setting the danger of exposing sensitive information against the performance impact of the complexity that the protection adds.
- **Latency (40).** Selecting a suitable Claude model can lower latency, since the models vary in capability and performance. The selection trades among speed, intelligence and cost.

Pace in the recorded run was roughly 5 to 6 seconds per question, which puts all 100 questions at several minutes. The evaluation is meant to mirror a production system, and running it in full may hit rate limits depending on the usage tier. Anyone conserving tokens can skip the full end-to-end evaluation. The accuracy figures belong to the two models named above, and current models will give different absolute values.